**When a thinking-clearing edit removes no thinking**

All prior thinking stays in the request even after a thinking-clearing edit is added, when that edit runs at its defaults on the Sonnet model of the Claude Cookbook notebook "Cost Optimization on the Claude API" (August 9, 2026). Keeping prior thinking is the default on that particular model, so the Claude API request does not change. The edit in question is part of the beta context editing feature (`betas=["context-management-2025-06-27"]`), and its entry in the `context_management` edits list is `clear_thinking_20251015`:

```python
{"type": "clear_thinking_20251015"}
```